To add a Workspace with a name, a Console color, an encryption key configuration, tags and a user profile in one call, post them as JSON to the Claude API:

```bash
curl https://api.anthropic.com/v1/organizations/workspaces \
    -H 'Content-Type: application/json' \
    -H 'anthropic-version: 2026-10-21' \
    -H "Authorization: Bearer $ANTHROPIC_API_KEY" \
    -d '{"name": "Workspace Name", "display_color": "#6C5BB9", "external_key_id": "ekey_01SDCCSbTxrXDpWc1phhtcfK", "tags": {"env": "prod", "team": "platform"}, "user_profile_id": "uprof_01SDCCSbTxrXDpWc1phhtcfK"}'
```

The API key travels in the `Authorization: Bearer` header. Neither the key in `external_key_id` (which needs CMEK, customer-managed encryption keys, enabled for the organization) nor the profile in `user_profile_id` can be replaced or removed later. The endpoint being called is Create Workspace, `POST /v1/organizations/workspaces`.